When yesterday's Claude Enterprise user activity has not shown up, the length of the delay suggests the cause. A short delay can come from an upstream data pipeline running late, and exact timing also differs from query to query. A delay far beyond the usual 1 day generally means that a data pipeline has failed at Anthropic, and a gap that lasts should go to support. To see where things stand, request the date from a Claude Enterprise Analytics API engagement or adoption endpoint: an unavailable date produces a 400 error stating the latest day that is available.